No manual paging code is needed to walk through all of an organization's Claude Tag Bundles (named sets of access for Claude in Slack) in Python. The underlying response is paginated: Bundles arrive newest first in `data`, along with a `next_page` field that can be `null`. The Python SDK retrieves further pages automatically when a `for` loop iterates over `client.beta.organization.claude_tag.bundles.list()`:

```python
client = anthropic.Anthropic()

for bundle in client.beta.organization.claude_tag.bundles.list():
    print(bundle.id)
```

Only Claude Enterprise organizations can call this beta API.